A support operations lead notices that her team's cloud-hosted agent repeats the same errors week after week and keeps missing how the team likes replies formatted. She wants lessons from earlier runs to carry into later ones.

Dreaming, a feature of Claude Managed Agents that Anthropic introduced at Code w/ Claude SF 2026, addresses this. It is a scheduled process that reviews past agent sessions, surfaces patterns in them, and curates memory, so that agents improve between runs. Anthropic names three kinds of material that get pulled into a more useful memory store: recurring mistakes, shared workflows, and team preferences. The repeated errors in her case fall under recurring mistakes, and the formatting habits fall under team preferences. Anthropic's May 12, 2026 recap listed dreaming as available to all developers on the Claude Platform.